**Ordering an effort comparison on Claude Sonnet 5.6**

When a team compares the five effort levels of Claude Sonnet 5.6, the order matters for cost. One level can hit the `max_tokens` limit and come back with no text, or spend far more tokens while the result gets no better. Because of those two outcomes, it should be tried only after the others. That level is `max`, set through the `output_config.effort` parameter of the Messages API.